A freelance developer spends his day in the terminal. His agent is partway through a long job, and he would like to watch it, send it a correction, and clear any tool call that is waiting on him, all without leaving the command line.

The ant CLI covers this. Version 1.32.0 added a command for Claude Managed Agents, announced in Anthropic's changelog on September 10, 2026:

```
ant beta:sessions connect
```

The command follows a session live. While connected, the developer can send messages to the session and allow or deny tool calls that are waiting. This fits with the auto permission policy, under which the server runs or denies each agent or MCP tool call, or pauses for approval when it can't decide. A paused call can be answered from the terminal.